A newly created TRES Finance rollup rule, which merges repetitive sub-transactions, begins as `PENDING` and activates on the next processing cycle. So that users see creation status at a glance, Claude is instructed to mark each per-rule result with a color. A failure is red, with the `message` quoted, when some issue has `blocking: true` and no `rollupRuleId` came back. A returned `rollupRuleId` earns yellow if its `validationIssues` are all non-blocking and green if there are none. This scheme is Step 6 of tres-rollup-rules, a skill in the TRES Finance plugin for Claude Code.